**What connects a Files API upload to a Claude message in Java?** *I'm fairly new to this. My upload call succeeds and I have a `FileMetadata` variable, but I don't see how it becomes part of what I send to Claude.*

The link is the file's ID, placed inside a document block. In the Claude Java SDK that block is a `DocumentBlockParam`, and its builder has a `fileSource` method that takes the ID:

```java
FileMetadata meta = client.files().upload(
    FileUploadParams.builder()
        .file(Paths.get("/path/to/doc.pdf"))
        .build());

DocumentBlockParam doc = DocumentBlockParam.builder()
    .fileSource(meta.id())
    .build();
```

`meta` is the `FileMetadata` returned by the upload, and `doc` is how your message references the file. Import `DocumentBlockParam` from `com.anthropic.models.messages`. The `client.files()` call needs SDK 2.56.0 or later and no beta header. A message that references an expired file fails.